**Q: Is it true that Anthropic's prior auth skill won't recommend denying a request?**

Yes, in its default mode. The Prior Authorization Review Skill in the Claude for Healthcare plugin recommends only APPROVE or PEND by default, and it never recommends DENY in that mode. A pended request leads to documentation requests, while an approved one gets an authorization number. The decision logic is configurable in the skill's `rubric.md` file, so the APPROVE-or-PEND limit describes the default setup. Whatever the skill recommends is a draft that a professional must confirm, reject, or override, and the payer organization stays responsible for the final authorization decision.